Some parts of a request need no rework when traffic goes from Claude Opus 5.5 to Claude Fable 5.2. Messages API calls and tool use follow the same patterns on both. Code that already avoids forcing a tool choice stays valid, since either model rejects forced tool choice with a 400 error. Neither model ever stops deciding for itself when and how much to think, the always-on behavior called adaptive thinking.